**Which tools need no handler code?**

*Small team, no appetite for writing tool handlers. Which Claude API tools run without any from us?*

Server tools do. They run on Anthropic's infrastructure, so your application contains no handler code for them. The group consists of web search, web fetch, code execution, advisor, tool search, and the MCP connector. This Python SDK request uses web search, and the cited results arrive in the same response:

```python
client = anthropic.Anthropic()
response = client.messages.create(
    model="claude-opus-5-6",
    max_tokens=4096,
    tools=[{"type": "web_search_20260209", "name": "web_search"}],
    messages=[{"role": "user", "content": "What is the latest on the Mars rover?"}],
)
print(response.content)
```

One exception applies: you see server tool results directly unless Claude calls the tool in the same group of parallel tool calls as one of your client tools, the tools that your application runs.